**Telling Claude how to fix a bad input**

Arjun's room-booking MCP App throws an error reading "Use a time between 09:00 and 17:00" when Claude sends an evening slot. He counts on Claude seeing that advice and retrying.

His booking action is an app tool, registered in the app's view (its rendered UI in Claude). An app tool reports failure by returning `isError: true` or throwing an error. Claude then receives an error result, but that result might not contain the tool's message.

A bad time is something Claude can recover from by changing an input, so Arjun returns a normal result that says what to change, using the MCP Apps SDK for TypeScript:

```ts
return {
  content: [
    { type: "text", text: "Nothing was booked. Call book_room with a time between 09:00 and 17:00." }
  ]
};
```

He keeps `isError: true` for failures that a different input can't fix. App tools aren't available in every organization or conversation.